**`error.details.error_code` on List Bundle Targets**

`error.details.error_code` is the place in an error response body that carries the specific error code of List Bundle Targets, the beta Claude API endpoint for listing a Claude Tag Bundle's Slack channels and workspaces. One value it can hold is `api_key_scope_missing`, which comes with HTTP status 403. Besides its own codes, the endpoint can return the general HTTP errors of the Claude API, as any method can.